An engineering manager finishes the walkthrough for running Claude Code sessions on her team's server, then notices that the process which was polling for work is gone.

This can happen with `claude self-hosted-runner setup`, the guided setup for a Claude Code self-hosted environment (public beta, Team and Enterprise plans). Its last step can stop the runner it started, the runner being the process that executes sessions. Leaving the setup before that step keeps the runner running.

How she restarts it depends on the version. With Claude Code v2.1.341 or later, the setup offers to start a stopped runner again when it ends, and she accepts the offer. Earlier versions make no such offer, so she follows `./runner-setup/CHEAT-SHEET.md`, the cheat sheet the setup wrote. With the runner up, she routes a session to the environment from claude.ai.